An IT engineer at a logistics company is scripting the rollout of Claude Enterprise to its dispatch planners. Her checklist says to add the company's own encryption key at 9 a.m. and invite staff to start chatting at 9:05, on the assumption that the key applies immediately.

That assumption doesn't hold. With customer-managed encryption keys (CMEK) on Claude Enterprise, a key takes effect up to a day after it is added. The delay matters because data written before the key takes effect is encrypted with Anthropic's key rather than the organization's.

If she wants the planners' first chats to fall under the company key, she should add the key first and allow a full day to pass before inviting them. The chats and project files they create once the key is in effect are also indexed for search under that key.